A game studio's tools programmer uses a refactoring helper that arrived with a Claude Code plugin. Its file contains `permissionMode: acceptEdits`, yet the line seems to have no effect.

This is intended behavior. The helper is a plugin subagent, meaning a specialized assistant defined in a plugin's `agents/` directory. For security reasons, Claude Code plugin subagents don't support three frontmatter fields: `hooks`, `mcpServers` and `permissionMode`. Claude Code ignores these fields when it loads agents from a plugin.

The programmer can get the fields working by copying the agent file out of the plugin. Placing it in the project's `.claude/agents/` makes it a project subagent for that codebase. Placing it in `~/.claude/agents/` makes it a user subagent, available in all of his projects. Both locations also rank above a plugin's `agents/` directory in priority.